A marketing coordinator turned off approval prompts for her weekly browser routine, yet Claude still stops and asks before using one particular connected tool. Last Monday her scheduled run finished with that tool's step missing, and she suspects a bug.

Both behaviors are expected in Claude in Chrome, available on paid plans. Her mode is "Skip all approvals," in which Claude doesn't pause to ask and nothing checks its actions automatically. That mode has an exception: a connector tool she has set to "Always ask." Claude is built to ask before each use of such a tool, even in Skip, and a scheduled task may finish without it.

She should look at which connector tools she marked "Always ask" and check the results of scheduled tasks that depend on them. Skip remains suitable only when she completely trusts every action, connector, file, and app involved.